**An MCP App is missing and Claude shows no message**

Suppose a developer marks a connector tool as a global entry point, so that people can open its MCP App without a request to Claude, but no tile appears and nothing explains why. That silence is normal, because Claude reports no error for an app it doesn't list on the **Artifacts** page at claude.ai/artifacts. Start by selecting the connector under your connectors, opening the three-dot menu and clicking **Refresh tools list**. If the app stays missing, review each condition on the tool, the connector, the account and the organization.